**My chat UI shows a typing bubble on `event_start` and clears it when the final message arrives. After an interrupt the bubble never goes away. Every preview ends with a final event, doesn't it?**

Not always. In Claude Managed Agents (beta), a preview opened by `event_start` normally ends with the buffered event, the complete event that has the same id. When the model request producing it ends early, through an error or an interrupt mid-stream, no buffered event is produced at all.

In that case the request's terminal `span.model_request_end` event closes the preview. Your UI therefore needs two exits: clear the bubble when the buffered event with the matching id arrives, and also when the producing request's terminal `span.model_request_end` arrives while the preview is still open.